An operations clerk at a logistics company has Claude create a handover document and supplies an identifier for where it should go. The identifier was pasted from an old note, and the request bounces back as containing a bad value.

The error is an upstream `400 invalid param`. According to the MCP troubleshooting guide in the partner-built Zoom plugin for Claude, it means that the MCP tool reached the downstream Zoom API, but one of the arguments passed along was invalid. One observed case was calling `create_file_with_content` with a bogus `parent_id`, which resembles the clerk's situation.

The guide's fix is to remove the bad argument or replace it with a valid value, and then retry the tool call. The clerk can either drop `parent_id` or supply a valid one before running `create_file_with_content` again.